The policy-monitor skill of the ai-governance-legal plugin (anthropics/claude-for-legal) illustrates a REQUIRED update with a hypothetical hiring case. The AI policy says "we do not use AI in employment decisions," while an AI Impact Assessment (AIA) approved an AI-assisted hiring screening tool with human review required. The policy needs updating because, even with human review, AI is then involved in employment decisions and "We do not use AI" is no longer accurate.